Saturday dates appeared where a developer at a cinema chain expected Fridays. She had just set an agent to compile ticket figures on Fridays at 8 PM New York time and suspected a mistake.

Her schedule was right. Creating a scheduled deployment in Claude Managed Agents (beta) returns `schedule.upcoming_runs_at`, a list of the next fire times meant for confirming the cron schedule. The values are UTC timestamps:

```json
{
  "type": "cron",
  "expression": "0 20 * * 5",
  "timezone": "America/New_York",
  "last_run_at": null,
  "upcoming_runs_at": [
    "2026-05-09T00:00:00Z",
    "2026-05-16T00:00:00Z",
    "2026-05-23T00:00:00Z"
  ]
}
```

Friday 8 PM in New York on May 8 is midnight UTC on May 9. These timestamps show the schedule exactly as configured. Actual execution has jitter applied to distribute load, up to 15 percent of the interval between runs, with a 5-second minimum and a 9-minute maximum.